**No prompt identifier at the start of a Claude Code session**

Before the user has entered anything in a Claude Code session, a status line script finds no identifier for the current prompt in its stdin JSON. The key is left out until that first input arrives, so the script should read it with conditional access. From then on, the UUID of the prompt being processed is available as `prompt_id`.

```bash
jq -r '.prompt_id // empty'
```